**Seeing which tools an MCP server returned**

To inspect the tools that a remote Model Context Protocol (MCP) server reported, look at the start of the Messages API response. Under the MCP connector's beta header `mcp-client-2026-11-21` or `mcp-client-2026-09-15`, each server that the API asked for tools during that response gets its own block there, so two servers asked means two blocks. The server appears in `mcp_server_name`, and a `tools` array gives every tool's `name`, `description` and `input_schema`. The `type` of these blocks is `mcp_tool_listing`.